# Beta Status of Claude Enterprise Administration and Compliance Endpoints, August 2026

Two APIs that serve Claude Enterprise (claude.ai) organizations changed status in August 2026. The Admin API manages the organization itself, and the Compliance API retrieves records such as session transcripts. Each moved part of its surface out of beta, on a different date.

**User management.** On August 19, 2026, the Admin API's user-management endpoints for Claude Enterprise organizations left beta. These endpoints cover members, invites, groups, and custom roles. Group and custom-role requests previously needed the header `anthropic-beta: ce-user-management-2026-07-13`, and they now work without it. An older script that keeps sending the header has its requests accepted unchanged.

**Session transcripts.** A week later, on August 26, 2026, the Compliance API session endpoints left beta for two products, Cowork and Claude Code.

That day also brought new beta coverage. The local session endpoints, which return transcripts of sessions on users' machines, began returning sessions from two more products for Claude Enterprise organizations. The `product_surface` value identifies the product:

| Product | `product_surface` | Status on August 26, 2026 |
|---|---|---|
| Claude Science | `claude_science` | Beta |
| Claude for Microsoft 365 in Excel, PowerPoint, Word, and Outlook | Values beginning with `office_agents` | Beta |

The Microsoft 365 sessions are identified by a prefix, so code that picks them out should test how the value starts instead of comparing it to one fixed string. No new credential is involved: the organization's existing Compliance Access Key retrieves these transcripts with the `read:compliance_user_data` scope.

The local session endpoints therefore had a mixed status after August 26, 2026, out of beta for Cowork and Claude Code sessions and in beta for Claude Science and Claude for Microsoft 365 sessions.